# Troubleshooting: a Claude Code plugin is enabled but its hooks never run

**Symptom.** A plugin shows as enabled in `/plugin`, yet its hooks do nothing.

**Likely cause.** A second enabled plugin, installed from a different marketplace, has the same manifest name (the `"name"` value in the plugin's manifest). Claude Code displays both as enabled but drops the hooks of one of them. The copy that keeps its hooks is the one that holds the name.

**Confirm it.** Run `/plugin` in your session and open the **Errors** tab. Look for a note attached to the copy that lost its hooks. The note identifies the copy holding the name, and it is repeated in the details of the left-out copy. Its opening words tell you which kind of hook is affected:

| The note begins | What was left out |
| --- | --- |
| `Its hooks.json hooks do not run` | Hooks in `hooks/hooks.json` |
| `Its hooks module does not load` | A hooks module |

You need Claude Code v2.1.296 or later to see this note, so its absence on an older version doesn't rule out the conflict.

**Fix it.**

1. Disable or uninstall the copy that the note names as the holder.
2. Run `/reload-plugins` in the session.

After the reload, the remaining copy's hooks are registered and the note is gone from the **Errors** tab.

**Exception.** Disabling isn't available when your organization's managed settings turn on the holder. The other copy's hooks then stay off while both are installed.